Attach Bundle, the beta Claude API endpoint that links a Claude Tag Bundle to a Slack channel or workspace, handles repeated calls by returning what is already there. If the Bundle is already attached to the channel or workspace named in the request, the response is the existing Bundle Target, the object that represents one Bundle attached to one channel or one workspace.